**Shape of a Plugins API error body**

The error body of the Claude Enterprise Plugins API follows the standard Claude API shape, with a top-level `request_id` to quote to support. `error.details.error_code` is added when one status has several causes that call for different handling, along with `plugin_id` or `plugin_version_id` when the cause involves one.

```json
{
  "type": "error",
  "error": {
    "type": "invalid_request_error",
    "message": "...",
    "details": {
      "error_code": "plugin_name_taken",
      "plugin_id": "plugin_01Hq3vX8kZcN2mB7pR4tY9wL"
    }
  },
  "request_id": "req_018EeWyXxfu5pfWkrYcMdjWG"
}
```